**Sending a PNG from disk to Claude in C#**

*I'm new to this. I have `chart.png` in my project folder and want Claude to look at it. How do I get the file into the request?*

Read the file's bytes, turn them into a base64 string, and wrap that string in an image content block. With the Anthropic C# SDK, the block is an `ImageBlockParam` whose `Source` is a `Base64ImageSource`:

```csharp
string imageData = Convert.ToBase64String(File.ReadAllBytes("chart.png"));

var image = new ImageBlockParam
{
    Source = new Base64ImageSource { Data = imageData, MediaType = MediaType.ImagePng },
};
```

`Data` holds the encoded string, and `MediaType.ImagePng` identifies the format as PNG. You need `using System;`, `using System.IO;` and `using Anthropic.Models.Messages;`. Put the block into the `new List<ContentBlockParam> { ... }` assigned to `Content` on your `UserMessageParam`, next to a `TextBlockParam` with your question.